**What exactly does `ant apply` read and create for the assistant-ui spreadsheet analyst, and which CLI version does it need?**

`ant apply` needs the `ant` CLI 2.0 or later:

```bash
brew install anthropics/tap/ant
```

In the assistant-ui × Claude Managed Agents quickstart it reads two files. The agent comes from `agents/spreadsheet-analyst.md`, whose frontmatter holds the model and tools (bash set to `always_ask`, plus the `show_chart` custom tool) and whose prose is the system prompt. The sandbox comes from `environments/spreadsheet-analyst.yaml`, which defines a cloud environment with open networking and pandas preinstalled. The command shows its plan, creates both resources once you approve, and records their IDs in `claude-lock.json`, which the app reads.